**How do I stop random callers from hitting the assertion service I built for self-hosted Claude Managed Agents? What can the server present to prove it's the server?**

With the `oauth_exchange` supplier, the server calls your callback for an assertion (a signed statement that it exchanges for a model gateway token). The `inference.credentials.assertion.auth` setting controls how it authenticates on that call.

To present a client certificate, use `type: mtls` with `cert_file` and `key_file`:

```yaml
auth: { type: mtls, cert_file: /etc/callback/client.pem, key_file: /etc/callback/client.key }
```

A bearer token works too. The server reads it from the file that you name:

```yaml
auth: { type: bearer_file, token_file: /etc/callback/token }
```

Pick the one that your callback can verify. This `auth` sits under `assertion` and covers the callback; the `exchange` block, which names the OAuth token endpoint, can take an `auth` of its own.